A researcher needs a number that no existing chart shows. Her usual route is to ask an internal team to build a new view of the data and then wait. She asks whether any pharmaceutical company has let researchers go to the data themselves.

Bristol Myers Squibb (BMS) has, according to Anthropic's case study "Speeding up new medicine discovery." Using Claude, BMS researchers could query, work with and analyze company data directly instead of relying on dashboards built by internal teams. This followed from the company-wide goal BMS set for Claude: to make decades of siloed data instantly accessible and actionable, no matter where it lives or which function owns it. The case study presents this as part of embedding Claude into the work of bringing medicines from research to patients.